A bash tool session in the Claude API cannot run any command that waits for input on stdin (standard input). The `vim` editor, the `less` pager and password prompts are all examples. The session is a bash process that the developer's application owns, and a command that sits waiting for input blocks it. Giving every command a deadline lets the application stop the shell, restart the session and return an error `tool_result` to Claude.